Per tool connector controls, announced on April 9, 2026 for Claude Cowork deployments, let admins restrict which actions are available within each MCP connector. An MCP (Model Context Protocol) connector links Claude to an outside tool. Anthropic's example was allowing read access but disabling write operations. The permissions apply org-wide and are configured from the admin console.